Some messages from a chemistry homework helper have been flagged, and the lead developer wants to read what the students asked and what Claude answered. Her first attempt, made with `roles/claude.viewer`, is refused with an HTTP 403 error, although the request only reads data.

The helper runs on Claude Models on Google Cloud (Anthropic managed). There, the prompts and responses of flagged messages are read through this route of the Safety Cases API:

```
GET /v1/compliance/review/items/{id}
```

Google Cloud IAM authorizes it with `complianceReviewItems.get`. Despite the `get` in its name, the permission is absent from the Viewer role and from `roles/claude.user`. The only predefined role that carries it is `roles/claude.admin`, so she needs that role on the Google Cloud project. The permission applies to every workspace in the organization, including workspaces that serve products other than the homework helper.